An engineer at a hiking-maps company prefers doing the math locally. She wants to download the underlying data of Anthropic's tamper-evident access record and compute everything on her own machine, without asking a server for ready-made answers.

The Access Transparency transparency log (beta) supports that through four of its six read-only Compliance API endpoints under `/v1/compliance/transparency_log/`:

- `GET /checkpoint` returns the latest signed checkpoint, a short text stating the log's origin, size and root hash.
- `GET /keys` returns the verifier key set, the public keys that sign checkpoints.
- `GET /tile/{level}/{index}` returns a tile of Merkle hashes.
- `GET /tile/entries/{index}` returns an entry bundle containing leaf bytes, the serialized events.

Checkpoints, tiles and entry bundles match the wire format of C2SP tlog-tiles, an open specification, exactly. The other two endpoints, `GET /inclusion` and `GET /consistency`, are conveniences, because every proof can be derived from tiles.